The `CLAUDE.md` guide of anthropic-sdk-python lists the reStructuredText (reST) constructs that contributors should not write in docstrings and comments: reST roles (`:class:`, `:func:`, `:meth:`), double-backtick literals, `:param x:` fields, and directives such as `.. warning::`. For reST that already exists, the guide limits the cleanup. Contributors convert it in a docstring they are already editing and don't churn the rest.